Token counts, a verdict and a written explanation arrive together when the grader in Claude Managed Agents (beta) finishes scoring an iteration against the rubric. Input, output, cache creation and cache read tokens sit inside `usage`, while `result` and `explanation` give the judgment. The JSON below shows the event that holds them, `span.outcome_evaluation_end`:

```json
{
  "type": "span.outcome_evaluation_end",
  "id": "sevt_01jkl...",
  "outcome_evaluation_start_id": "sevt_01def...",
  "outcome_id": "outc_01a...",
  "result": "satisfied",
  "explanation": "All 12 criteria met: revenue projections use 5 years of historical data, ...",
  "iteration": 0,
  "usage": {
    "input_tokens": 2400,
    "output_tokens": 350,
    "cache_creation_input_tokens": 0,
    "cache_read_input_tokens": 1800
  },
  "processed_at": "2026-03-25T14:03:00Z"
}
```